Rahul's Python app has reached the point where Claude asks to run his search function, and he needs to know which function it wants and with what arguments. He was about to parse the printed output as a string.

The Anthropic Python SDK already returns this as an object. When Claude calls a tool, the response content includes a `ToolUseBlock`, like this one from Claude Haiku 5.5:

```python
ToolUseBlock(id='toolu_01SpdeYBZfEhEMHUgC45MLau', caller=DirectCaller(type='direct'), input={'topic': 'Miami Grand Prix 2026 race winner'}, name='web_search', type='tool_use')
```

The `id` starts with `toolu_`. The `caller` field here holds `DirectCaller(type='direct')`. The `input` dictionary carries the tool arguments, `name` identifies the tool, and `type` is `'tool_use'`. With that block stored as `block`, Rahul checks that `block.name` is `web_search` and passes `block.input["topic"]` to his function.